**Q: I'm nervous about verifying our domain in Claude during work hours. Won't that lock everyone out until SSO is finished?**

It won't. Domain verification only proves that your organization owns the company's domain, and on its own it has no effect on whether existing users can reach Anthropic's products. What it does is let you configure single sign-on (SSO) for accounts on that domain. Access for end users changes only after SSO has been set up and explicitly enforced. This holds for Claude Team plans, Enterprise plans and Claude Console organizations, so verifying the domain leaves your colleagues' logins as they are.